**When PowerShell disappears from a Claude Code session**

On Windows with Git Bash, the PowerShell tool (in preview) can vanish silently, or Claude can end up with no shell tool whatsoever. Both outcomes trace back to denying Bash through a settings file or `--disallowedTools`. Silent loss of PowerShell alone follows a scoped rule such as `Bash(git push *)`. Loss of both tools follows a rule removing all of Bash, such as bare `Bash`. Claude Code does this because Bash rules don't govern PowerShell, which could otherwise run what was denied. It happens unless `CLAUDE_CODE_USE_POWERSHELL_TOOL=1` is set or a scoped `PowerShell` rule exists.